**Our Compliance API settings job gets a 403 on every call. The key has `read:compliance_org_settings`, which is the settings scope, right?**

That scope is retired and no longer authorizes any Compliance API request. A scope is a permission attached to a key, and a Compliance Access Key (`sk-ant-api01-...`) carrying only this one gets a 403 `permission_error` every time it calls the organization settings endpoint:

```text
Missing required scopes. Got: ['read:compliance_org_settings'] Needed one of: ['read:compliance_org_data', 'read:org_audit']
```

`Got:` lists what your key holds, and `Needed one of:` lists what the endpoint accepts. Recreating the key with the same scope is not possible, because the retired scope can't be selected or granted at key creation. Create the replacement with `read:compliance_org_data`.